# Worked example: a workspace stops allowing a session's inference geography

A team runs a session with async tools in Claude Managed Agents (beta, header `managed-agents-2026-04-01`). Partway through, the workspace stops allowing the inference geography that the session uses. The problem can show up in two places.

**On the event stream.** A `model_request_failed_error` appears. This type is shared by other failed model requests, and the error's message doesn't name the geography, so the engineer has to think of checking the workspace's allowed geographies.

**In the session status.** After the `session.error` event, the session still reads `running`. The engineer first suspects a hang, but this is expected. Many errors stop the agent while leaving its scripts open, and the session stays `running` while scripts are open.

**On the sending side.** The application tries a `user.message` event and receives status 400. It also holds an answer to one of the agent's calls, and that answer might be refused with the same error.

The team has two actions available:

- Allow the geography in the workspace again, and then send a message. This is the fix for both the rejected message and the failed model request.
- Interrupt the agent. An interrupt still works while the geography is disallowed, and it's how open scripts are ended.

Suppose the team interrupts. The server can close calls at an interrupt, and a closed call gets an error result that the application never sent. If the team's own code is doing the work for such a call and that work must not continue, the code has to stop it.